A yoga teacher cannot say what she wants her webpage to look like, but she knows what she dislikes. The draft from Claude uses a blue that reminds her of a bank and lettering that she has seen everywhere.

Her dislikes are usable instructions. Claude can sometimes opt for functional design choices such as standard fonts and default colors, and telling Claude what not to do is one way to steer it away from them. Phrases such as "avoid generic corporate blue" and "don't use default typography" name the exact choices to leave out. She adds both to her next message and asks Claude to revise the page. The same approach works in a first prompt, where she could rule out generic layouts, AI-looking gradients, or too much symmetry.